**Decision guide: should a customer leave their own API key for Linked billing?**

Some apps call the Claude API with a key that the customer handed over. Linked billing, a feature of Claude Platform OAuth (beta), is the alternative: your operator service account sends the requests, and the customer's linked Claude organization pays for them. Ask these questions before you switch a customer.

*Does the workload use Message Batches, Claude Managed Agents, or billable code execution?* These features can't bill a customer, so after the move you pay for them. If Anthropic has limited your organization to billing customers, you can't use them at all.

*Whose limits and terms does the customer depend on?* After the move, the requests run in your organization, under your rate limits and your data terms. Four things on the customer's side don't apply to those requests: zero data retention, a business associate agreement (BAA), customer-managed encryption keys (CMEK), and an IP allowlist.

*How will the usage appear to you?* Each customer has a user profile in your organization, listed on the User profiles page of the Claude Console. Requests that the customer pays for raise that profile's **Requests** figure and leave **Your spend** unchanged.

If both costs are acceptable, the move has three steps. Link the customer and store the `connection_id`, which identifies the record tying their organization to the profile. Stop using their key, and bill their requests as your operator service account with `bill_to: "user_profile"` in `billing_policy`. Finally, delete the API key that you stored and let the customer know that you deleted it.